Cost is the first question at a ticketing company whose two agents both need better judgment. One handles complex venue-migration tasks on a Claude Sonnet model; the other tidies event listings on a Claude Haiku model.

Claude's advisor tool (beta, header `advisor-tool-2026-03-01`) keeps each model as the executor that does the work and adds a higher-intelligence advisor it can consult. A Claude Opus advisor suits both agents, with different cost expectations. For Sonnet on complex tasks, Opus keeps total cost similar or lower. For Haiku, the bill rises above Haiku alone but stays below what switching the executor to a larger model would cost.

On the Messages API, each agent adds an `advisor_20260301` tool named `advisor` whose `model` is an Opus ID forming a valid pair with its executor. Results are task-dependent, so the company should evaluate both pairings on its own jobs.